**Inviting someone with a different email domain to Claude Team**

I assumed I could invite any email address to our Claude Team plan. Our contractor's address is on a domain we don't use. Will an invite work?

Only if that domain is one of your organization's allowed email domains. On the Claude Team plan, every member needs an address on an allowed domain to be invited, so an address outside that set doesn't qualify. If the contractor uses a public provider like @gmail.com, @yahoo.com or @hotmail.com, you can add it as a permitted domain for members. Those public domains stay off limits for the account creator, who must have a business email address.